**Q:** Exit condition for a Claude Managed Agents event loop with custom tools? Python. Currently `while True` and it never stops.

**A:** Break on a `session.status_idle` event, but check its stop reason first. When `event.stop_reason.type` is `"requires_action"`, the session is idle because it is waiting on your client, so the loop has to keep streaming. Break only when the stop reason is something else. A guard on the `case` expresses this:

```python
with client.beta.sessions.events.stream(session.id) as stream:
    for event in stream:
        match event.type:
            case "agent.custom_tool_use":
                ...  # handle by event.evaluated_permission
            case "session.status_idle" if event.stop_reason.type != "requires_action":
                break
```

A `session.status_terminated` event is also a reason to leave the loop. A stream that closes before you read the status that ends the turn calls for a reconnect.